**Seeing the calls that Claude's code makes**

When a script written by Claude calls a tool, the call is not hidden inside the script. The Claude API response lists it separately, with the tool's name, the JSON input and an ID that begins with `toolu_`. One call in the Claude Cookbook's Python example of November 24, 2025, which used `claude-sonnet-4-6`, looked like this: tool `get_custom_budget`, ID `toolu_01E5bqQ4xKX7FTdhh6xLkw4E`, input `{"user_id": "ENG001"}`, and a caller that the visualizer labeled "code execution environment". That entry is a Tool Use block, and the feature that lets Claude's code call tools in this way is Programmatic Tool Calling (PTC).